**Five mistaken beliefs about tool calls in the Claude Messages API**

Forced tool use, in what follows, means a `tool_choice` type of `any` (Claude must call a tool and picks which) or `tool` (Claude must call the named one).

**"A 400 error on a forced call goes away with the right thinking setting."** That is false for Claude Fable 5.2, Claude Fable 5.1, Claude Mythos 5.2, Claude Mythos 5.1, Claude Opus 5.6, Claude Opus 5.5, Claude Sonnet 5.6 and Claude Sonnet 5.5. They return the error for both types regardless of thinking, and they need an alternative to forced tool use. Every other model, Claude Opus 5 included, accepts it.

**"A prompt can get Claude to explain itself before a forced call."** On Claude Opus 5 and the other accepting models, the `tool_use` block comes first and no explanation precedes it, requested or not. According to Anthropic's testing, this doesn't appear to reduce performance.

**"With adaptive thinking on, a forced response includes thinking."** Adaptive thinking does work with forcing on models that accept it. Claude Opus 5 nevertheless skips thinking when the call is forced, and the response holds no `thinking` block.

**"`any` alone covers both the call and its inputs."** The guarantee of a tool call plus schema-matching inputs comes from combining `any` with strict tool use, which is `strict: true` on the tool definitions. The eight models named above reject `any`, so the combination can't be used there.

**"The API always catches a bad entry in `input_examples`."** That field lists sample inputs for a tool, each of which has to satisfy the tool's `input_schema`. An invalid one usually draws a 400 error. In some cases, such as a schema containing a `pattern`, no check runs and Claude sees the faulty sample, so validation is the developer's job.